A security engineer at a bank wants a map of every way an attacker could abuse a Model Context Protocol (MCP) deployment. Since his employer is a financial institution, he assumes the finance community group will produce it.

General security threat modeling and MCP-wide attack-surface analysis belong to the MCP Security IG (Interest Group), not to the Financial Services Interest Group (FSIG). The two groups do exchange work. FSIG provides financial-sector requirements as input to the Security IG and shares financial-sector incident review use cases with it; in the other direction, FSIG consumes and draws on the Security IG's threat models. The engineer should take his attack-surface questions to the Security IG. If he also has a bank-specific requirement or an example of reviewing an incident, FSIG is the group that passes such material to the Security IG.